An infrastructure agent has two modes: inspect, where it only reads, and repair, which an on-call engineer switches on with a button. The developer knows of two Claude Platform ways to avoid showing Claude every tool at once and must pick one.

The deciding question is who chooses. Tool search serves discovery: Claude finds what it needs in a large tool library on its own. Mid-conversation tool changes serve control: the application decides that the tool set has changed and says so explicitly. Typical triggers are a mode switch, a resource that became available, or a capability to revoke.

The repair button is a mode switch, so mid-conversation tool changes fit. With a beta header (`inline-tools-2026-09-15` or `mid-conversation-tool-changes-2026-07-01`) on a supported model such as Claude Opus 5.6, the app sends `tool_addition` blocks on entering repair and `tool_removal` blocks on leaving. Tool search would suit a large catalog where few tools matter per request.